A firmware engineer named Tomasz is writing the receiving code for an nRF52 board, and he needs to know which message marks the start of a transfer from the Claude desktop app and which marks the end.

In the Hardware Buddy BLE protocol (REFERENCE.md in anthropics/claude-desktop-buddy), a folder dropped on the Hardware Buddy window is sent as a folder push, and two commands frame it. The desktop opens with `char_begin`, which carries a `name` and a `total`, and closes with `char_end`. The device answers each with an ack, a reply that repeats the command's name:

```
desktop:  {"cmd":"char_begin","name":"bufo","total":184320}
device:   {"ack":"char_begin","ok":true}

          ...repeat file/chunk/file_end for each file...

desktop:  {"cmd":"char_end"}
device:   {"ack":"char_end","ok":true}
```

Between those two exchanges, the `file`, `chunk` and `file_end` sequence repeats once for each file in the folder. Tomasz can treat `char_end` as the sign that the last file has been sent.